**Q: `spend_limit` exists in my Claude Code status line JSON, so `used_usd` should be safe to read directly, right? I also set `CLAUDE_CODE_DISABLE_NONESSENTIAL_TRAFFIC`, if that matters.**

No, its presence doesn't guarantee the dollar fields. Behind a Claude apps gateway, your script gets the percentage in `rate_limits.spend_limit` before `used_usd`, `limit_usd`, and `period`, so treat those three as optional and give each a fallback:

```bash
jq -r '.rate_limits.spend_limit.used_usd // empty'
```

Your variable matters on older versions. Before Claude Code v2.1.295, setting `CLAUDE_CODE_DISABLE_NONESSENTIAL_TRAFFIC` turned off the request that fetches these fields, so they stayed absent. They also need v2.1.284 or later on Claude Code and the gateway.